# True or false: four claims about Claude's preserved thinking

Background: Claude's `thinking` blocks carry a signature tied to the conversation before them. On replay, a prefix check verifies that this earlier content is unchanged. The setting `block_binding.prefix_mismatch_behavior` chooses between `"error"` and `"drop_block"`.

**"Our responses on Google Cloud show no `input_transformations`, so no thinking is being dropped."**
False. The field is missing whenever the beta `thinking-binding-controls-2026-08-01` does not reach the API, and drops then go unreported. Google Cloud reads just one `anthropic-beta` header, so a client that sends one header per beta loses names. Send them comma-separated in a single header.

**"Taking an untrusted file out of the opening message improves safety, so the check lets it pass."**
False. Removing a file or stored memory from the opening message or from `system` invalidates all earlier thinking. On 2026-12-16 the Claude API was observed returning a 400 for this in `"error"` mode. Whoever moves the text must delete every earlier `thinking` and `redacted_thinking` block once, between tool rounds, and record the strip.

**"A tool result with injected instructions should be deleted outright."**
False. Its `tool_use` needs a matching `tool_result`, so keep the block and swap its content for a short note. Delete the thinking blocks after it, then inspect the tool calls made since and undo what needs undoing.

**"Adding a `text` block after the last `tool_result` is as safe for the check as adding a mid-conversation system message."**
True. Each one only appends, so the check is unaffected by the choice. The choice still matters for whether Claude Sonnet 5.5 or Claude Haiku 5.5 heeds a user's words, which belong in the `text` block.